Claude's Ultra plan lets a user claim a username and make their profile public, as described in Anthropic's December 9, 2026 announcement of the Explore page for sharing artifacts. The username can't be changed later, so Anthropic suggests picking one that the user likes. Profiles on Team and Enterprise plans can't be made public. In the EU and UK, public profiles aren't available, but a user with an Ultra plan can still claim a username.